`max_iterations` is an optional field of the `user.define_outcome` event in Claude Managed Agents, the event under which the harness grades each iteration against a rubric and the agent revises. Its default is 3 and its maximum is 20. This Python event, sent through `client.beta.sessions.events.send`, sets it to 5, with `STARTER_RUBRIC` standing for a string of criteria.

```python
{
    "type": "user.define_outcome",
    "description": "Write a competitor-pricing report as report.md",
    "rubric": {"type": "text", "content": STARTER_RUBRIC},
    "max_iterations": 5,
}
```